**`docker` and `file` permission changes in Claude Code 2.1.214**

`docker` commands carrying daemon-redirect flags began triggering a permission prompt in Claude Code 2.1.214; previously they ran without one. The covered cases are `--url`, `--connection`, `--identity` and Podman's remote mode, and the rule includes the Podman `docker` shim. `file` commands changed too. When they use `-m`/`--magic-file` or `-f`/`--files-from`, they require permission instead of being auto-allowed as read-only.